"Linked cloud account" is Anthropic's umbrella term, and the object behind it changes with the cloud provider. On AWS, the linked object is an account. On Google Cloud it is a project, and on Microsoft Azure it is a subscription. Whichever form it takes, the link proves to Anthropic that the organization administers that object, so approved programs can apply where the organization uses Claude. Each one can be linked to only one organization at a time, and only Anthropic can unlink it or move it.